**Lab: exploring Anthropic Ruby SDK objects in a console**

Open a Ruby console with the `anthropic` gem loaded and an API key in `ANTHROPIC_API_KEY`. The steps assume that at least one message batch exists.

**1. Fetch a page.** The Claude API returns lists in pages. `page.data` holds the current page's items, and `auto_paging_each` requests further pages as iteration needs them.

```ruby
anthropic = Anthropic::Client.new
page = anthropic.messages.batches.list(limit: 20)
batch = page.data[0]
page.auto_paging_each { |item| puts(item.id) }
```

**2. Read a field in other ways.** Like every parameter and response object in the SDK, `batch` descends from `Anthropic::Internal::Type::BaseModel`. Bracket access reaches all fields, including those unknown to the SDK. Pattern matching destructures known fields.

```ruby
batch[:id]
batch => {id: id}
```

**3. Convert and print.** The base class supplies `#to_h`, `#deep_to_h`, `#to_json` and `#to_yaml`. Pretty-printing works on an instance and on the class itself.

```ruby
puts(batch.to_yaml)
pp(batch)
pp(batch.class)
```

**4. Compare.** Equality is structural, meaning that it depends on values. List again, and the comparison below is true if both calls returned the same values for that batch.

```ruby
again = anthropic.messages.batches.list(limit: 20).data[0]
batch == again
```

**5. Look at an enum constant.**

```ruby
Anthropic::MessageCreateParams::ServiceTier::AUTO # :auto
```

The value is an ordinary symbol. The gem does not depend on `sorbet-runtime`, so it cannot supply Sorbet's `T::Enum` instances. It uses "tagged symbols", which are always primitives at runtime. The tag shows up in the Sorbet type checker, which reveals this constant as `T.all(Anthropic::MessageCreateParams::ServiceTier, Symbol)`.